# Troubleshooting: The Claude API Returns a 429 Error

**Symptom.** A request to the Claude API fails with a 429 error.

**Cause.** A 429 is what the Claude API sends back when a rate limit has been exceeded. Three key metrics are currently in use: requests per minute (RPM), input tokens per minute (ITPM), and output tokens per minute (OTPM). Going over any single one of them is enough to produce the error. A low request count does not rule out rate limiting, since the input token or output token limit may be the one that was crossed.

**Diagnosis and fix.**

1. **Read the error itself.** The 429 error describes which rate limit was exceeded, so there is no need to guess between RPM, ITPM and OTPM.
2. **Look at the `retry-after` header.** It accompanies the 429 error and indicates how long to wait. Hold off for that long before sending the request again.
3. **Match the remedy to the metric.** When the error names RPM, the number of calls per minute is the problem. When it names ITPM, look at how much input is being sent each minute. When it names OTPM, look at how much output is being generated each minute.
4. **Check the actual limits.** The Claude Console shows your organization's current usage tier (the level that defines its limits) along with the limits themselves. Compare those values with your traffic to see how far over you are.

**A common misdiagnosis.** A developer sees 429 errors while sending only a few requests, each containing a very long document, and concludes that something other than rate limiting must be wrong. If the error names ITPM, the explanation is input token volume, and the RPM figure was never the relevant one.